**Our security team handed me a Compliance Access Key and asked for plugin and connector data. Do those live under `/v1/compliance/`?**

No. Neither one is a Compliance API resource. Plugins and plugin marketplaces belong to the Admin API's Plugins API. Connectors, along with members' requests for them, belong to the Admin API's Connectors API.

The key you were given can still read both. A Compliance Access Key with the `read:compliance_org_data` scope may call the read endpoints of either API directly, but only while the Compliance API is on.

The Connectors API has extra conditions. It is in beta for Claude Enterprise organizations, it isn't available to organizations with HIPAA readiness enabled, and each request must carry `anthropic-beta: ce-connectors-2026-09-16`.